**An agent launches a dev server in its sandbox, the user steps away for ten minutes, and the process is gone. That never happened on 0.15.0. Self-hosted Claude Managed Agents, Kubernetes. What changed?**

The idle default got shorter. In releases after 0.15.0, an idle sandbox on Kubernetes ends after about 5 minutes, and any processes that the agent left running end with it. The old default was 30 minutes, which is why a ten-minute break used to be harmless.

To get the earlier behavior back, set `sandbox.idleTimeout` to `30m`. Make the change in every sandbox values file (such as `cma-values.yaml`), not only in one of them. The setting is worth adding whenever your agents leave processes running.